**Java developer here. If the WAG token is bad, does the whole turn blow up? What do I check?**

That depends on when the failure happens. In Claude Managed Agents, a workload authorization grant (`wag`) credential (beta) fails when Anthropic can't get a valid access token or when the MCP server rejects the token.

- **While connecting to the server:** the session emits a `session.error` event, and the turn carries on without that server's tools.
- **During a tool call:** the session emits an `agent.mcp_tool_result` event with `is_error` set. In the Java SDK that field is `isError`, as in PHP; C# and Go spell it `IsError`.

Handle both event types, since each one covers a different moment.